**Caching and batching are done. What do I cut next on my Claude API bill?**

You have reached the tradeoff levers, and effort and budgets come first among them. Free wins such as prompt caching and batch processing lower what you pay while output quality stays the same. Starting with effort (how deeply the model thinks and calls tools) and budgets, every remaining lever gives up some capability in exchange for lower cost, and that includes model choice and multi-model architectures.

Since quality can now drop, test these levers against an eval, meaning a fixed set of tasks with an outcome check. Change one thing, run the eval, and then keep or revert the change before trying the next one.